`read:analytics` is the scope required by the cost endpoint of the Usage and Cost Analytics API. A scope is a permission attached to an Enterprise Admin API key, and the Claude Enterprise organization's primary owner picks the scopes when creating that key in claude.ai. The Spend Limits API has its own scopes: `read:spend_limits` for `GET` endpoints and `write:spend_limits` for `POST` and `DELETE` endpoints. A workflow that calls both APIs can run on a single key, provided the key holds the scopes of every API involved.